# Review: a team runbook for the MCP Inspector web client

A teammate submitted this runbook for testing MCP servers:

```bash
# 1. Launch
mcp-inspector --web --config ./mcp.json
# 2. Add the staging server in the UI; it gets saved to mcp.json
# 3. Open one browser tab per server, as many as needed
# 4. Clean up with GET /api/mcp/sessions and DELETE /api/mcp/sessions/<id> (no token needed)
```

**Steps 1 and 2 conflict.** With `--config <path>` the Inspector treats the file as read-only. It is never written or seeded, and the server list can't be edited. Switching to `--server-url <url>` or a positional command would not help, since those give a single ad-hoc server held in memory, also not editable. Use `--catalog ./mcp.json` for an editable list backed by that file.

**Step 3 overlooks a browser limit.** A browser allows only six HTTP/1.1 connections per host, shared among all tabs of that origin. For that reason each Inspector tab holds exactly one open event stream to the backend and routes all of its sessions (the connections the backend holds open) onto that stream. Each additional tab keeps one more stream open against the same pool, so "as many as needed" is not accurate.

**Step 4 has the right routes and the wrong assumption.** `GET /api/mcp/sessions` lists sessions and `DELETE /api/mcp/sessions/<id>` terminates one, but both require the session token, like any `/api` route. The token is per-launch; for scripted launches, pin a known value with the `MCP_INSPECTOR_API_TOKEN` environment variable.